A video editor receives a raw file captured by a colleague's meeting bot. After she converts it, the playback is garbled, and she asks the developer what went wrong.

A YUV file recorded with the Zoom Meeting SDK on Windows plays back corrupted because of mixed resolutions or incorrect parameters, according to the Zoom plugin's Windows reference in Anthropic's knowledge-work-plugins repository. The fix has three parts. The developer checks the console output for resolution changes during the recording. He changes the bot to create a new file whenever the resolution changes, so that no file mixes frame sizes. The editor verifies that her ffmpeg conversion command matches the actual resolution. For a 1280x720 recording, the reference's command is:

```cmd
ffmpeg -video_size 1280x720 -pixel_format yuv420p -f rawvideo -i output.yuv output.mp4
```

For a file recorded at another size, she replaces the `-video_size` value with the real dimensions.